Coblis and Sim Daltonism are the two colorblind simulators named as examples in the data-visualization skill of Anthropic's knowledge-work-plugins repository on GitHub. The skill, which belongs to the Data Analyst plugin, recommends testing charts with a colorblind simulator as part of its color-blindness guidance. The two tools are offered as examples of such a simulator, not as the only acceptable choices.